**Reading spend limit errors and upstream warnings from the gateway**

A message in the form "spend limit reached · resets Dec 1" tells a developer that the limit has been hit and when it resets. Any text configured as `admin.blocked_message` comes after it. For a failed upstream call, the warning identifies the upstream itself in addition to the provider. These two improvements were made to the Claude apps gateway in Claude Code 2.1.319.